**I copied the PDF-to-image command from Anthropic's example DOCX skill. Is the trailing `page` a keyword telling the tool to split by page?**

No, `page` is only the prefix for the output file names. The DOCX skill shown in Anthropic's November 19, 2025 article "How to create Skills" uses this command to turn PDF pages into images:

```bash
pdftoppm -jpeg -r 150 document.pdf page
```

With that prefix the files come out as `page-1.jpg`, `page-2.jpg` and so on. The other two options control the image itself. `-r 150` sets the resolution to 150 DPI, and the skill notes that you can adjust it to balance quality against file size. `-jpeg` selects JPEG output, and `-png` replaces it if you prefer PNG.